Ines inherited a web app that downloads the full list of Model Context Protocol (MCP) servers whenever someone searches. When a request fails, the code launches another complete download alongside those already running.

The app is an aggregator, a downstream consumer of the MCP Registry REST API (in preview), and three changes bring it in line with recommended practice. She uses an HTTP client that negotiates and decodes compression, such as `curl --compressed`:

```bash
curl --compressed "https://registry.modelcontextprotocol.io/v0.1/servers?limit=100"
```

Next, she persists the results locally and answers searches from that copy, which avoids repeating a full crawl for each user request. Finally, she changes the error handling. A request that fails or is rate limited gets retried with backoff, meaning a wait before trying again, rather than setting off concurrent full downloads.